# LLM-Based Re-ranking with Claude

Hybrid retrieval is a search design that queries two indexes, a vector index and a BM25 index, and merges what they return into one list. The approach works well, but the merged list is not always in the best order. Queries that contain specific terms or abbreviations are the typical weak spot: a section that matters less to the question can land above the one that matters most.

LLM-based re-ranking, as taught in the Claude Academy course "Claude with Amazon Bedrock", addresses this ordering problem. It is a post-processing step, which means that it does not replace either index. It runs after the vector and BM25 results have been merged, takes those search results, and asks Claude to reorder them by relevance to the user's question.

The flow has five steps:

1. Run the hybrid search (vector + BM25) as usual.
2. Merge the results from the two indexes.
3. Pass the merged results to a re-ranker function.
4. Have the re-ranker send everything to Claude with a specific prompt.
5. Receive from Claude a reordered list of the most relevant documents.

The first two steps are the existing hybrid pipeline, and the last three are the addition.

Re-ranking carries a cost along with its benefit. Search accuracy improves significantly, because the ordering now draws on Claude's understanding of context and relevance. Latency also goes up, because the retriever has to wait for Claude's response before it can hand back results.